To tell whether a request falls under the retention and HIPAA terms of Claude Managed Agents, look at its path. The beta product is not HIPAA eligible, and it is not eligible for zero data retention (ZDR) unless it is self-hosted Managed Agents under Legacy ZDR. Those terms, which also govern outcomes (sessions graded against a rubric), list three applicable endpoints:

* `/v1/agents`
* `/v1/sessions`
* `/v1/environments`